A developer working out how much room a Claude API request needs has to add up more than the user's typed text. Tool definitions take space, as does the system prompt, and so does each image, document, and tool result inside `messages`. Room is also needed for what Claude produces on that turn, extended thinking included. All of these draw on one shared limit, the model's context window.